Tomás is a contract developer who has inherited a client's old application. General talk about updating legacy software doesn't help him much, because he needs a tool that he can set up and point at the client's repository.

The tool to learn about is the code modernization plugin, which Anthropic covers in its on-demand webinar "Modernizing Legacy Code with Claude Code." The presenters, from Anthropic's Applied AI and Claude Code teams, go inside the plugin and explain how it works. The webinar also covers two practical steps: how to install the plugin, and how to run it on one's own codebase. For Tomás, that means the session addresses both what the plugin does and how to get started on the application he inherited. The webinar is at https://claude.com/resources/webinars/modernizing-legacy-code-with-claude-code.